**Q: I remember the Claude Cookbook routing demo having one sample ticket per team, so all four specialists get exercised. Is that right?**

Not quite. The customer support example in the "Basic workflows" notebook (December 19, 2024) defines four routes (`billing`, `technical`, `account` and `product`) but tests only three tickets. An LLM classified each one, and each reached a different specialist prompt:

- John's "invalid password" login problem went to `account`.
- Sarah's unexpected $49.99 card charge, when she thought she was on the $29.99 plan, went to `billing`.
- Mike's question about bulk exporting project data to Excel went to `technical`.

The `product` route was never selected in the recorded run, so the notebook shows no sample output from the product specialist prompt.